**`/code-review` as the ultrareview fallback**

`/code-review` reviews your changes locally in Claude Code. It is the command to run when you can't use ultrareview, the research preview feature that reviews code in a cloud sandbox through `/code-review ultra`.

```text
/code-review
```

Ultrareview requires a claude.ai sign-in, and your plan, provider and organization settings also affect whether it can run. When one of those blocks it, the local command is the alternative.